https://github.com/modelcontextprotocol/servers is the GitHub address where hundreds of additional MCP servers can be found. MCP servers provide access to services and tools through the MCP protocol, and this collection goes beyond the example remote MCP servers that Anthropic shows for Claude Platform. Anyone who connects a remote server to Claude with the MCP connector API should trust it and review its security practices and terms first.